Claude Managed Agents is a beta feature, used with the beta header `managed-agents-2026-04-01`, in which an agent can run code in a cloud sandbox. If that sandbox has `limited` networking, the code inside it cannot count on the whole Claude API: the API rejects some calls that come from these sandboxes. An affected call keeps working once it is moved out of the sandbox. Before December 14, 2026, the API still accepts many of these calls, so the move should be finished before that date.